# Questions and answers on the pdf skill in Anthropic's anthropics/skills repository

The pdf skill (`skills/pdf/SKILL.md` in the GitHub repository anthropics/skills) is a folder of instructions that Claude loads when a user wants to do something with PDF files. These questions cover its command-line tools, common tasks and quick reference.

**Which shell tools does Anthropic's pdf skill cover, or is it all Python?**

It covers both. Alongside its Python libraries, the pdf skill in the anthropics/skills repository shows four command-line tools. Two come from poppler-utils: `pdftotext`, which pulls text out of a PDF, and `pdfimages`, which pulls out images. The third is `qpdf`, shown merging files, splitting off page ranges, rotating pages and removing passwords. The fourth is `pdftk`, which the skill marks "if available" and shows for merging, splitting and rotating.

**I need a PDF's text in a plain file from the terminal, without the layout getting lost. And only the first few pages. How?**

Anthropic's pdf skill uses `pdftotext`, part of poppler-utils, for this. The plain form takes the input PDF and the name of the text file to write. The `-layout` flag keeps the layout, and `-f 1 -l 5` restricts the extraction to pages 1-5.

```bash
# Extract text
pdftotext input.pdf output.txt

# Extract text preserving layout
pdftotext -layout input.pdf output.txt

# Extract specific pages
pdftotext -f 1 -l 5 input.pdf output.txt  # Pages 1-5
```

**Is qpdf really the one Anthropic's pdf skill recommends for joining PDFs on the command line?**

Yes. The Quick Reference table in the pdf skill lists qpdf as the best tool for the "Command line merge" task and abbreviates the command as `qpdf --empty --pages ...`. In the full example, the files to join come after `--pages`, a double dash closes that list, and the name of the merged file comes last. Here `file1.pdf` and `file2.pdf` end up together in `merged.pdf`:

```bash
qpdf --empty --pages file1.pdf file2.pdf -- merged.pdf
```

**qpdf: pull out a page range?**

Name the input file, then give `--pages . ` with the range, a double dash, and the file to write. Anthropic's pdf skill shows two such commands under "Split pages". The first puts pages 1-5 of `input.pdf` into a new file called `pages1-5.pdf`, and the second puts pages 6-10 into `pages6-10.pdf`. Each command writes one range to one new file.

```bash
qpdf input.pdf --pages . 1-5 -- pages1-5.pdf
qpdf input.pdf --pages . 6-10 -- pages6-10.pdf
```

**The first page of my document is sideways. I assumed qpdf only merges and splits, so do I have to write Python to turn it?**

No, qpdf rotates pages too. Anthropic's pdf skill gives a one-line command with the `--rotate` option. In the value `+90:1`, the part before the colon is the rotation and the part after it is the page, so this command turns page 1 by 90 degrees. It reads `input.pdf` and writes the result to `output.pdf`:

```bash
qpdf input.pdf output.pdf --rotate=+90:1  # Rotate page 1 by 90 degrees
```

**I forgot the password on a PDF. Will the qpdf command in Anthropic's pdf skill strip it off for me?**

Not that command, because it takes the password as an argument. The pdf skill's "Remove password" example passes the known password through `--password=` and adds `--decrypt`, which produces a decrypted copy of the file. It suits the case where you have the password and want a version of the PDF without one. Here `mypassword` stands for the real password, `encrypted.pdf` is the input and `decrypted.pdf` is the output:

```bash
qpdf --password=mypassword --decrypt encrypted.pdf decrypted.pdf
```

**I've used pdftk for years. Does Anthropic's pdf skill have anything for it?**

It does, with the condition that the heading reads "pdftk (if available)". The skill shows three operations. Merging lists the input files followed by `cat output` and the new file name. Splitting uses the `burst` operation on the input file. Rotating uses `rotate 1east` and writes to the file named after `output`.

```bash
# Merge
pdftk file1.pdf file2.pdf cat output merged.pdf

# Split
pdftk input.pdf burst

# Rotate
pdftk input.pdf rotate 1east output rotated.pdf
```

**My PDF is a scan of paper pages. How does Anthropic's pdf skill get words out of something like that?**

It uses OCR (optical character recognition), and it turns the PDF into images first. `convert_from_path` from pdf2image produces the page images, and `pytesseract.image_to_string(image)` reads the text from each one. Both packages must be installed with `pip install pytesseract pdf2image`.

```python
import pytesseract
from pdf2image import convert_from_path

images = convert_from_path('scanned.pdf')

text = ""
for i, image in enumerate(images):
    text += f"Page {i+1}:\n"
    text += pytesseract.image_to_string(image)
    text += "\n\n"

print(text)
```

**How would I stamp the same watermark on every page?**

Anthropic's pdf skill does it with the Python library pypdf. The watermark is the first page of a separate PDF. The code loops over the document, merges that page onto each page with `page.merge_page(watermark)`, adds the page to a `PdfWriter`, and writes the finished file.

```python
from pypdf import PdfReader, PdfWriter

watermark = PdfReader("watermark.pdf").pages[0]

reader = PdfReader("document.pdf")
writer = PdfWriter()

for page in reader.pages:
    page.merge_page(watermark)
    writer.add_page(page)

with open("watermarked.pdf", "wb") as output:
    writer.write(output)
```

**If I dump the pictures from a PDF with pdfimages, I get numbered files starting at 000, right?**

Right. The `pdfimages` tool from poppler-utils, run the way Anthropic's pdf skill shows it, takes the input PDF and a prefix for the output names. It extracts all the images and numbers them after that prefix, so the command below yields `output_prefix-000.jpg`, then `output_prefix-001.jpg`, and onward. The skill's example includes the `-j` flag:

```bash
pdfimages -j input.pdf output_prefix
```

**New to pypdf. How do I lock a PDF with a password, and why does the example have two strings?**

The two strings are a user password and an owner password, in that order. Anthropic's pdf skill reads the original file, copies all its pages into a `PdfWriter`, calls `writer.encrypt("userpassword", "ownerpassword")`, and only then writes the output.

```python
from pypdf import PdfReader, PdfWriter

reader = PdfReader("input.pdf")
writer = PdfWriter()

for page in reader.pages:
    writer.add_page(page)

writer.encrypt("userpassword", "ownerpassword")

with open("encrypted.pdf", "wb") as output:
    writer.write(output)
```

**I figured Anthropic's pdf skill just uses pypdf for everything. Is that its advice?**

No. Its Quick Reference table picks a best tool for each task. It names pypdf for merging, with `writer.add_page(page)`, and for splitting, with one page per file. Extraction goes to pdfplumber: `page.extract_text()` for text and `page.extract_tables()` for tables. New PDFs are created with reportlab, through either Canvas or Platypus. For OCR of scanned PDFs the table lists pytesseract and notes "Convert to image first".

**What happens when someone asks Claude to fill in the fields of a PDF form? Is the method in the pdf skill's main file?**

The main file, `SKILL.md`, hands that job to another file. Anthropic's pdf skill tells Claude that if a PDF form needs filling out, it should follow the instructions in `FORMS.md`. The Quick Reference row for "Fill PDF forms" gives the best tool as "pdf-lib or pypdf (see FORMS.md)", and where other rows show a command or code, this one says "See FORMS.md". Of the two tools, pdf-lib is a JavaScript library and pypdf is a Python library.

**I work in JavaScript and I'm hitting errors. Am I right that Anthropic's pdf skill keeps that sort of material in a separate reference file?**

Yes, in `REFERENCE.md`. The "Next Steps" list at the end of the pdf skill's `SKILL.md` sends readers to that file for three things: advanced usage of pypdfium2, JavaScript libraries (it names pdf-lib), and troubleshooting guides. The main file itself covers essential operations with Python libraries and command-line tools. Form filling is the one item in that list that points elsewhere, to `FORMS.md`.